Starting a dynamic workflow run is the agent's decision in Claude Managed Agents (beta). A run is an execution of a workflow, and the agent authors that workflow too. As a result, the API offers no call and the SDK no method for launching one. A developer has two inputs. The agent's `system` prompt can state which tasks call for a run, and the `user.message` that describes the work gives the agent the task to judge. A user may also ask for a run directly in that message.